**Someone called our Claude cost work a "hillclimb." Meaning what?**

It is the method that becomes available once your project has an eval, a set of checks that scores the model's output. You pick one cost lever, change only that, and run the eval. Then you keep the change or revert it, and move to the next lever. If you lower effort and shorten a system prompt in the same run, the score cannot tell you which one moved it, so each change gets its own run. In the `/claude-api cost-optimize` workflow this loop is Step 3. An eval validates only the traffic class it covers, so a nightly job needs its own coverage apart from an interactive path.